Clients, matters, packets, and people each have a by-ID tool in the Litera connector for Claude: `foundation__get_client_by_id`, `foundation__get_matter_by_id`, `foundation__get_packet_by_id`, and `foundation__get_person_by_id`. Two more tools, `foundation__nl_search` and `foundation__get_table`, complete the Foundation group of six. Under separate prefixes, the connector offers `foundation365__list_clients`, `foundation365__search_matters`, and `foundation_finance__search_foundation_finance`. A firm needs the matching Litera Foundation products to use them.